Concluding that `v2` ties the baseline because their separate intervals overlap is a mistake when reading a hillclimb eval report (claude-api skill, state schema v2). Subtracting the reference from the variant within each case cancels the variance between cases, which gives a more powerful comparison and can reveal a difference clearly away from zero. The separate, unpaired intervals belong to `SplitScore`, and the case-by-case comparison to consult is `PairedDelta`.